**Expertise that should stay in the current Claude Code conversation**

Sometimes the aim in Claude Code is for Claude to know more about the task at hand, with that expertise applying from one part of the conversation to the next. Handing the work to a subagent doesn't fit, because a subagent operates in its own isolated context. The fitting feature is a skill, which adds its knowledge directly to the ongoing conversation.